Three parts of a tile URL can be malformed and earn a `400` from the beta Access Transparency transparency log: the `level`, the `index`, and the width of a partial tile. To write them correctly against the Compliance API, use the standard grammar for `{level}` and `{index}`, write large-tree indexes in the style of `x001/234`, and append `.p/{width}` for a tile that is not yet full. All of these rules are those of the open tlog-tiles specification, applied with no deviation.